"Stream-first" names the ordering rule for Claude Managed Agents sessions in the Anthropic Go SDK (beta namespace): call `client.Beta.Sessions.Events.StreamEvents` before `client.Beta.Sessions.Events.Send`. The rule exists because the stream carries only the events that occur after it has opened.

```go
stream := client.Beta.Sessions.Events.StreamEvents(ctx, session.ID, anthropic.BetaSessionEventStreamParams{})
defer stream.Close()

if _, err := client.Beta.Sessions.Events.Send(ctx, session.ID, anthropic.BetaSessionEventSendParams{
    Events: []anthropic.BetaManagedAgentsEventParamsUnion{{
        OfUserMessage: &anthropic.BetaManagedAgentsUserMessageEventParams{
            Content: []anthropic.BetaManagedAgentsUserMessageEventParamsContentUnion{{
                OfText: &anthropic.BetaManagedAgentsTextBlockParam{Text: "Summarize the repo README"},
            }},
        },
    }},
}); err != nil {
    panic(err)
}
```

Reading with `stream.Next()` begins after the send.